**The step that comes before raw video subscription**

Subscribing to a participant's raw video in the Zoom Meeting SDK for Windows has a prerequisite, according to the partner-built Zoom plugin's zoom-meeting-sdk-windows skill: raw recording has to be running already. The application asks the meeting service for its `IMeetingRecordingController*`, tests whether recording is possible with `CanStartRawRecording()`, and gives up unless the answer is `SDKERR_SUCCESS`. A 500-millisecond pause for initialization follows in the example, placed right after the call that begins the recording, `StartRawRecording()`.

```cpp
// STEP 1: Start raw recording FIRST (required!)
IMeetingRecordingController* recordCtrl =
    meetingService->GetMeetingRecordingController();
if (recordCtrl->CanStartRawRecording() != SDKERR_SUCCESS) return false;

recordCtrl->StartRawRecording();

// Wait for recording to initialize
std::this_thread::sleep_for(std::chrono::milliseconds(500));
```